**Finding out what belongs in an Agent Skill**

While working through a BigQuery analysis with Claude using ordinary prompts, a developer naturally shares context, preferences and procedural knowledge: table names, what each field means, typical query patterns, and rules like "always exclude test accounts". Details that keep being repeated deserve attention. Once the task is finished, the developer picks out whatever would serve similar work later. That reusable context, discovered with no Skill loaded, becomes the material for a new Agent Skill and its `SKILL.md` file.